**Detecting that a fallback model answered**

To tell whether a server-side fallback model produced a response from the Claude API's beta Messages endpoint (`POST /v1/messages`), scan `usage.iterations` for an entry whose `type` is `fallback_message`. Finding one means that the fallback served the turn. Only the iteration that completed the returned message gets this type, and it comes as the turn's terminal entry. Ordinary `message` entries can precede it, because both a hop that declined and the serving hop's earlier tool-loop iterations are recorded as `message`.